Lowering `max_tokens` is not required when the Claude API Python SDK refuses a long non-streaming call with `ValueError`. That error comes from a guard against requests estimated to run past roughly 10 minutes, which exists because idle connections drop. Turning the call into a streamed one resolves it, through either `messages.stream()` or `stream=True`. A developer who prefers not to stream has another way to silence the guard, an explicit `timeout` override.

```python
with client.messages.stream(
    model="claude-opus-5-6",
    max_tokens=64000,
    messages=[{"role": "user", "content": "Write a detailed manual"}]
) as stream:
    message = stream.get_final_message()
```